**Q: Does our self-hosted Claude Managed Agents server look up current token prices when it tracks spending against a session budget?**

It uses the prices in `pricing.models`, whose defaults are Anthropic's list prices as of your server's release. The server computes a session's cost for session budgets from those figures.

To change them, map a model ID to its `input` and `output` prices, in US dollars per million tokens, with each price in quotes:

```yaml
pricing:
  models:
    acme-sonnet:
      input: "3"
      output: "15"
```

Any model that you leave out keeps its default price, so you list only the ones you want to set. `pricing.models` is file only and has no environment variable. Watch the units: these prices are in dollars, while a budget's amount is in cents, so `"500"` is $5.